Each team at a weekend hackathon gets a workspace, and the organizers' script adjusts everyone's caps as rounds progress. On Sunday some updates fail, and the developer needs the log to say why.

The Set Workspace Rate Limits endpoint, part of the Rate Limits API on Claude Platform, separates failures by status code:

* **404:** the workspace isn't found, or `rate_limit_id` names a rate limit group that the workspace can't use.
* **400:** the request is invalid, or the workspace is archived.

An eliminated team whose workspace was archived produces a 400, even though the request body is fine. A mistyped workspace ID produces a 404. For a 404 on a workspace that does exist, calling the workspace list endpoint with `include_inherited=true` returns the groups that can have limits set, each with its `rate_limit_id`.

These calls use Admin API credentials. Setting workspace limits is not available on Claude Platform on AWS.